**When the sandbox proxy needs to see inside HTTPS**

Jonas, a DevOps engineer, is setting up `mask` credential substitution in Claude Code's sandbox, and it isn't working. His sandboxed commands talk to APIs over HTTPS, and the sandbox proxy can't read what is inside those encrypted requests.

He is missing `sandbox.network.tlsTerminate`. This experimental Claude Code setting makes the sandbox proxy terminate TLS so that it can read the contents of HTTPS requests, and `mask` credential substitution requires it. The key is unset by default, so the proxy neither terminates nor inspects TLS. Jonas adds it to his user settings, since its scope is user or managed:

```json
{
  "sandbox": {
    "network": {
      "tlsTerminate": {}
    }
  }
}
```

A colleague assumes that requests will now be screened by what they contain. They won't be, because TLS termination doesn't add content filtering.